Grace, a freelance web developer, corrected a wrong path in her Claude for Desktop settings, saved, clicked the window's close button and opened the app again. Nothing changed. She has repeated this three times and now doubts her edit.

The edit may be fine. Closing the Claude for Desktop window does not fully quit the application, so changes to the Model Context Protocol (MCP) server configuration in `claude_desktop_config.json` do not take effect. A proper restart means quitting the whole app and then launching it again.

On macOS she can press Cmd+Q or choose "Quit Claude" from the menu bar. On Windows the route is the Claude icon in the system tray: right-click it and pick "Quit" or "Exit". Linux users right-click the tray icon and select "Quit", or run `pkill -f claude-desktop`.